**Runbook: a Claude Managed Agents session or uploaded file seems to have vanished from the Console**

**When to use this.** Your service created a Claude Managed Agents session, file, message batch or skill, and a teammate cannot see it in the Claude Console. Apart from organization-level requests, each Claude API request runs in exactly one workspace (a division of the organization), so the Console may simply be showing a different one.

**1. Get the workspace ID.** Read the `anthropic-workspace-id` response header. It holds the `wrkspc_`-prefixed ID that the request's API key or access token resolved to, even when that is the default workspace. For a session, take it from the response to the call that creates the session. The header is not special to the Messages API, and the accessors that read it there also work on other Claude API endpoints.

**2. If the header is empty, check the request.** It is absent when the credential resolves to no workspace, for example on Admin API requests, and when the request failed before authentication completed, for example with a 401 error.

**3. Translate the ID to a name.** Open the Workspaces page in the Claude Console and find the ID.

**4. Switch workspace.** On a page such as Files, select that name in the workspace picker and look again.

**5. Note the accounting.** The same ID confirms which workspace's usage, cost and rate limits the request counted toward.

**Afterward.** Store the header value whenever a session is created, so that step 1 becomes a lookup.